App Bridge (also written AppBridge) is a module in the MCP Apps SDK for developers who build a Model Context Protocol (MCP) client and want it to support MCP Apps, the interactive HTML interfaces that servers return to a chat. The module handles rendering apps in sandboxed iframes, message passing, tool call proxying and security policy enforcement. The `basic-host` example in the modelcontextprotocol/ext-apps repository shows how to integrate it.